While using `/security-review` in Claude Code, or a skill that injects dynamic context, you may be told that something was not run, ran anyway, or was blocked by a hook. The exact texts are `[not run: blocked by hook`, `Not run in /<name>` and `Ran anyway in /<name>`. The mechanism these messages are tied to is PreSkillShellCommand decision control.